Beta header `resumption-2026-10-08` belongs to Resumable Messages, a beta feature of the Claude API, and it has to outlast a handoff between models. When Claude refuses a turn and a different model takes it over, the application keeps this header on every request that follows. Those requests also return each complete content block exactly as the API delivered it. That includes the blocks of the refused response and the `fallback` block, which marks the point where the other model took over.